Viktor maintains a Model Context Protocol (MCP) client that loads agent playbooks from many servers. He wonders what to do if the playbook format one day changes in a breaking way, and he is tempted to drop his old parser as soon as a new version appears.

The MCP Skills Extension proposal (SEP-2640, created 2026-04-23) addresses this. The playbooks are skills, and their format belongs to the Agent Skills specification, whose future revisions apply automatically. Should that specification change in a backwards incompatible way, clients have two duties of different strength. They MUST honor whatever backwards compatibility mechanisms the Agent Skills specification provides. They also SHOULD keep supporting the specification as it stood before the incompatible change. Viktor is therefore required to implement any such mechanisms, and the recommended course is to retain his older parsing path.